Binder-gauntlet's batching rule, in the step catalogue of Anthropic's `life-sciences` repository, normally gives each tool its own run per batch of candidates. It also allows two light steps that always follow each other to share one run, written in this generic form:

```
step-one && step-two
```

The example it gives is backbone generation followed by sequence design. The names `step-one` and `step-two` are placeholders; the real commands are those recorded in the user's `TOOLS.md`.